**Grafana's datasource `resources` endpoint**

`GET/POST /api/datasources/uid/{uid}/resources/{path}` proxies calls through Grafana to a datasource's own API. The datasource is identified by `{uid}`. For Prometheus datasources, the grafana-api skill reference in Anthropic's claude-tag-plugins repository gives three paths, where the leading dots stand for the `/api/datasources/uid/{uid}` prefix:

```
.../resources/api/v1/metadata
.../resources/api/v1/label/__name__/values
.../resources/api/v1/series
```